**The code exchange for our Claude Linked billing app gave us tokens, but none of them is a refresh token. Did we misconfigure something?**

Most likely you didn't ask for one. Linked billing, part of the Claude Platform OAuth beta, uses the scope `billing:attribution`, and that scope alone doesn't return a refresh token. Two things have to be true to get one. Your app needs **Offline access** turned on, and your pushed authorization request, the back-end call to `auth.claude.com` that starts the approval, needs both scope values:

```json
"scope": "billing:attribution offline_access"
```

Check whether you need a refresh token before changing anything, since that depends on how your back end bills. For a customer who is already linked, adding `offline_access` creates a new connection that replaces the earlier one.